**Q: My understanding is that answers from the Enterprise Search plugin for Claude show where the information came from and carry some measure of confidence. Is that correct?**

Yes, on both counts. The Enterprise Search listing in the Claude marketplace says that when Claude synthesizes results from your connected company tools into a single answer, the answer includes source attribution and confidence scoring. Source attribution ties the answer back to where the information was found. The listing names two factors behind the confidence scoring: freshness and authority. Both features accompany the combined answer that Claude builds after running targeted searches across every connected source.